**`client.messages.create` in the RAG classifiers**

`client.messages.create` is the Anthropic Python SDK call that both retrieval-augmented (RAG) classifiers make in the Claude Cookbook guide "Classification with Claude". It sends the prompt as one user message to `claude-haiku-5-5` (Claude Haiku 5.5), with `max_tokens=4096` and `stop_sequences=["</category>"]`. The prompt asks for the label between category tags, so generation ends right after the label. The code then joins only the text blocks of the response and keeps what follows `<category>`.

```python
MODEL = "claude-haiku-5-5"

response = client.messages.create(
    messages=[{"role": "user", "content": prompt}],
    stop_sequences=["</category>"],
    max_tokens=4096,
    model=MODEL,
)
text = "".join(b.text for b in response.content if b.type == "text")
return text.split("<category>")[-1].strip()
```